# Design note: what a protected MCP server says when a request fails

This note covers error behavior for a Model Context Protocol (MCP) server that validates OAuth access tokens over HTTP.

**Challenges are complete.** A challenge is the `WWW-Authenticate` information sent with a `401` or `403`. Where the SDK permits, both responses carry `resource_metadata` and `scope`. All scopes an operation needs are listed together in one challenge. The `offline_access` scope appears neither in challenges nor in the `scopes_supported` list, since the MCP server has no need for refresh tokens.

**Outages are reported as server errors.** Validation can depend on the authorization server's JWKS endpoint, which supplies keys, or on its token introspection endpoint. When the MCP server cannot reach the one it uses, it answers with a `5xx` status. Answering `401` would send users through login again, and logging in does nothing to repair the outage. Teams that start from the example servers in MCP's authorization guide should know how they differ: the TypeScript and Python examples return `5xx`, while the C# example does so only until it has downloaded the keys once.

**Clients see generic errors.** Details stay in the server's own logs. Those logs are scrubbed of `Authorization` headers, tokens, authorization codes, and secrets.

**Server credentials stay with the server.** The credentials that the MCP server uses to call the introspection endpoint are kept apart from client credentials and are never used in end-user flows.